Tax season pushes a bookkeeping firm's assistant across three models: routine files start on Claude Opus 5, and harder ones climb to Claude Opus 5.5 or Claude Opus 5.6. The developer wonders whether the reasoning about a client's deductions survives each hop, and whether dropping back down later is harmless.

That reasoning travels in thinking blocks, which the code sends back to the Claude API with the conversation. Going up keeps it. Opus 5.5 reads Opus 5's blocks, and Opus 5.6 reads blocks from both Opus 5.5 and Opus 5.

Going down loses it for that request. Opus 5.5 can't read Opus 5.6's blocks, and Opus 5 can't read blocks from either newer model. The API drops unreadable blocks without an error and doesn't bill them. Change the model ID, keep sending the whole history, and leave the thinking blocks in place.